**`keyless_sign_in_enabled`**

`keyless_sign_in_enabled` identifies an entry in the `updates` array of a `ClaudeOrganizationSettingsUpdated` activity from the Claude API's `GET /v1/compliance/activities` endpoint. It records a change to the setting that allows members to use the API without an API key, by signing in to an app. Both value fields are optional booleans or null. A null `previous_value` has a specific meaning: the setting had not been set for the organization, so it was on.

```json
{
  "type": "keyless_sign_in_enabled",
  "current_value": false,
  "previous_value": null
}
```